**`phone:read:detectable_personal_location` and `phone:read:location_sharing_permission`**

`phone:read:detectable_personal_location` is the granular OAuth scope for the Zoom Phone Dashboard endpoint "List detectable personal location users", and `phone:read:location_sharing_permission` is the scope for "List users permission for location sharing". The granular scopes reference in the partner-built Zoom plugin, part of the anthropics/knowledge-work-plugins repository, lists both of them with an `:admin` and a `:master` variant.

```
phone:read:detectable_personal_location:admin
phone:read:detectable_personal_location:master
phone:read:location_sharing_permission:admin
phone:read:location_sharing_permission:master
```